Which call gets the secrets? A Python developer wiring up a coding agent for a laundromat machine-monitoring service tried to fit the GitHub credentials into the agent definition.

Claude Managed Agents splits GitHub setup across two calls. `client.beta.agents.create` declares the GitHub MCP server and the tools, with no auth. `client.beta.sessions.create` then attaches the vault for MCP auth through `vault_ids` and mounts the repository through `resources`:

```python
session = client.beta.sessions.create(
    agent=agent.id,
    environment_id=env_id,
    vault_ids=[vault_id],
    resources=[{
        "type": "github_repository",
        "url": "https://github.com/owner/repo",
        "authorization_token": os.environ["GITHUB_TOKEN"],
    }],
)
```

Both secrets enter at this second call. The vault contains the GitHub MCP OAuth credential, and `authorization_token` is the separate token for cloning the repo. The agent definition keeps only the name, the model, `mcp_servers` and `tools`.